# Practice problems: editing the `multiagent` field of a Managed Agents agent

Each problem concerns Claude Managed Agents (beta) outside Amazon Bedrock, where an agent can move from the older `coordinator` type, `{"type": "coordinator", "agents": [...]}`, to `multiagent_20261001`.

**1. An engineer plans to send the new type first and the agent list in a later call. What goes wrong?**

A change of type replaces the whole `multiagent` block, and every member absent from the request takes its default. The complete block belongs in one `agents.update()`. Sessions created earlier continue with the old block.

**2. The old `agents` list holds `"agent_abc123"`, `{"type": "self"}` and an advisor (a model the agent consults mid-turn). Where does each go?**

The first two move to `subagents.predefined_agents` in the same forms. The advisor leaves the list and becomes a member of its own, `advisor: {"type": "enabled", "model": ...}`. With `workflows` enabled, the same update carries the `system` prompt line that says when to start a workflow run.

**3. The old list held an advisor and nothing else. Write the new block.**

```python
multiagent = {
    "type": "multiagent_20261001",
    "advisor": {"type": "enabled", "model": advisor_model},  # model from the old entry
    "subagents": {"type": "disabled"},
    "workflows": {"type": "disabled"},
}
```

That agent does its own work, so neither delegation nor workflows is wanted.

**4. The coordinator pins an inference geography with `model.inference_geo`, and one listed agent leaves it unset. Does the update save?**

It fails with a 400 validation error. The coordinator and every roster member must carry the same value, or none of them may set one. The rule is also checked at session creation when a `model` override changes any pin.